A line in one policy such as "see the PTO policy for accrual rates" can stop making sense once the policy it points to is rewritten. Defined terms that the edited text uses or defines, and state supplements that modify it, can break in the same way. Anthropic's employment-legal plugin has Claude search the handbook for all three and flag every reference that no longer holds, in the cross-reference step of its `handbook-updates` skill.